**We've used Claude Code for a while and dump all our team conventions into CLAUDE.md. That's where institutional knowledge goes, right?**

CLAUDE.md is one possible home, but not the only one. "The AI-native SDLC playbook", a Claude Academy course for organizations already using Claude Code, considers three places for a piece of institutional knowledge: CLAUDE.md, a skill, or a hook. The course teaches you to choose among them for each piece of knowledge. To give one example of a hook's role, the playbook uses hooks to hold actions such as a release until a person approves. SDLC in the title stands for software development lifecycle.